`/ai-governance-legal:customize`, a skill in Anthropic's claude-for-legal repository, treats five items as shared-profile changes: company name, industry, jurisdictions, practice setting and stage. It tells Claude to write these to the shared file:

```
~/.claude/plugins/config/claude-for-legal/company-profile.md
```

Claude is also to add a note that the change affects all 12 plugins, and that any plugin reading the jurisdiction footprint now sees the new value.